**Q: I authorize the caller when the original `tools/call` creates the task. After that, anyone who has the task ID can poll it without more checks, correct?**

That isn't enough. The Model Context Protocol Tasks extension (SEP-2663, created 2026-04-27) requires that servers MUST perform authentication and authorization checks on each task-related request, to ensure the client has permission to access that task. The extension's task methods are `tasks/get` for polling, `tasks/update` for submitting input, and `tasks/cancel` for requesting cancellation, so each call to them needs the check.

This auth binding is a separate rule from the one on task IDs, which servers MUST generate with enough entropy that third parties cannot enumerate or guess them.